The ap-processor skill in Anthropic's small-business plugin lists large equipment purchases among the categories that routinely go wrong. Under its coding rules, equipment over the owner's capitalization threshold, the amount above which a purchase is treated as an asset, is coded as a fixed asset and not as an expense. The choice matters because it changes the P&L (profit and loss statement) and the tax return. Claude is told to ask for the threshold once and remember it.